**What's the gcloud command for the sandbox add-on that self-hosted Claude Managed Agents needs, and should I upgrade GKE before or after running it?**

Upgrade before, if you can. For a new install of the latest release, move the cluster to 1.36.3-gke.1767000 or later first. The Agent Sandbox add-on's hard minimum is GKE 1.35.2-gke.1269000. Then enable it:

```bash
gcloud beta container clusters update <cluster> --enable-agent-sandbox
```

If it turns out that the add-on was already on, check whether you need to migrate. That check applies even to a cluster with no sandboxes in it. Should the cluster remain on a version before 1.36.3-gke.1767000, hold automatic upgrades, and migrate your sandboxes after the install and before the hold ends.